Some growers using a crop-logging service will register through Claude's account prompt and later arrive by way of the service's own login page. The developer needs to know that both doors open onto one account.

One step in testing sign-up from your connector checks exactly this. The feature, part of the Signing in with Claude beta, offers **Continue with Claude** in a dialog box when people add a connector. After creating an account that way on the connector's test page on claude.ai, she logs out of her product and returns to the test page. She clicks **Test again** and this time chooses **Use a different login**. Her own login page should appear. There she clicks her Claude sign-in button and completes the connection, and she should reach the same account that the dialog box created.